**Workflow runs versus batching on a roster**

A workflow run, the background execution of an agent-written program in Claude Managed Agents (beta), finishes a job without batching when the job has more pieces than the roster can run at once. The roster is the set of agents a coordinator delegates to directly, each working in a session thread. A session holds 25 child threads at once, so larger jobs on a roster alone have to go in batches. Runs are available when `workflows` is enabled on the `multiagent_20261001` type.